Copying a Python snippet into a TypeScript file leaves a parking-app developer with a name that doesn't match: `client.beta.memory_stores.create`. He needs a lasting home for what the permit-renewal agent learns, and a colleague on the Go billing service will soon need the same thing.

The feature is the memory store in Claude Managed Agents (public beta), a workspace-scoped collection of small text documents that persists across sessions. Each SDK spells the create call in its own style:

| SDK | Create call |
| --- | --- |
| Python | `client.beta.memory_stores.create(name=..., description=...)` |
| TypeScript | `client.beta.memoryStores.create({...})` |
| Go | `client.Beta.MemoryStores.New(ctx, ...)` |

TypeScript uses camel-case `memoryStores`. Go capitalizes each part, names the method `New` and takes `ctx` first. Whatever the language, the store's description is passed to the agent so that it knows what the store holds, and it should be written for the model.